A site reliability engineer at a games studio has a home-made alarm that counts incoming Claude spans on his collector and pages him when the count falls. It cannot tell a quiet hour from a failed delivery.

The Claude API reports delivery results itself. Retrieve a Telemetry Destination (`GET /v1/organizations/telemetry_destinations/{destination_id}`) reads an OpenTelemetry export destination, and the most recent results sit under `delivery_health.traces` in three fields: `last_error`, `last_error_at` and `last_success_at`. The example response shows this shape:

```json
"delivery_health": {
  "traces": {
    "last_error": "last_error",
    "last_error_at": "2019-12-27T18:11:19.117Z",
    "last_success_at": "2019-12-27T18:11:19.117Z"
  }
}
```

His alarm can fetch the destination by its `tdst_...` ID, compare the two timestamps, and put the `last_error` text into the page it sends him.